**Runbook: cleaning up after an interrupted load test of Claude Message Batches (Java)**

Use this runbook when a test harness has submitted Message Batches to Claude and exited before saving their IDs. A Message Batch is a group of Messages API requests processed asynchronously. Most finish within 1 hour and the maximum is 24 hours, so the work may continue after the harness is gone.

**Step 1. Recover the IDs.** The Claude Java SDK prints the ID of each batch with one chain of three calls, `list()`, `autoPager()` and `forEach`:

```java
client.messages().batches().list().autoPager().forEach(b -> System.out.println(b.id()));
```

**Step 2. Load a batch that belongs to the test.** With one of the printed IDs in a variable named `batchId`, fetch the batch and look at its state:

```java
MessageBatch batch = client.messages().batches().retrieve(batchId);
System.out.println(batch.processingStatus());
```

**Step 3. Stop it.** The `cancel` method takes the batch ID and hands back a `MessageBatch`:

```java
MessageBatch canceled = client.messages().batches().cancel(batch.id());
System.out.println(canceled.processingStatus()); // canceling
```

Expect the word `canceling` on the returned object. When a script tests a status in code, for example against `MessageBatch.ProcessingStatus.ENDED`, it must use `equals`, because `processingStatus()` returns a class and not a Java enum.

**Scope.** All three steps use `client.messages().batches()`, the path for ordinary batches. The SDK has a second path, `client.beta().messages().batches()`, which any batch that needs a beta feature goes through.